A property management firm is designing a database table that mirrors the logins Claude holds for its maintenance and leasing tools. The developer needs to know which columns the platform fills in by itself.

In the Claude Tag API, a beta offered only to Claude Enterprise organizations, a Bundle credential in a response adds these fields to the ones sent when creating it:

- `type` is a string whose value is always `bundle_credential`.
- `id` is the credential's ID and begins with `apc_`.
- `bundle_id` is the ID of the Bundle.
- `read_only` is a Boolean that is `true` for a read-only credential.
- `created_at` and `updated_at` record when the credential was added and last changed.
- `last_used_at` records its most recent use and is `null` until the first one.

All three timestamps use RFC 3339. The developer makes `id` the table's key and allows an empty `last_used_at` column.